**The stream stopped on `max_tokens`. Two strict tool calls had finished cleanly before that, and only the third was partial. Fine to execute the first two?**

No. For streamed strict tool calls on the Claude API (tools defined with `strict: true`), two conditions must both hold before you run anything in the response: the stream ends with `message_stop`, and the stop reason is `tool_use`. A `max_tokens` stop fails the second test. After any stop other than `tool_use`, or after an `error` event, the last call might be incomplete, and even a block that closed normally isn't safe to run. Collect the calls as they stream, wait for the end, check both conditions, and only then execute them.